Leo is chatting with a clothing shop's returns assistant, which runs on the Claude API, when he realizes that he typed the wrong order number in his first message. The shop's developer, Nadia, is considering an edit button that would overwrite the old message in the saved conversation list.

The right approach is to put the correction in the next message. The app keeps Leo's first message as it is, and Leo simply writes the right number as a new message. Claude receives the whole list, so it sees both the mistake and the fix.

Overwriting carries a risk. If an app changes a message it has already sent, Claude's saved thinking no longer matches the conversation, and on some models, including Claude Opus 5.6, the API can then return a 400 error instead of a reply. Nadia drops the edit button.